A `CLAUDE.md` that tells Claude in words to read `AGENTS.md` is an unreliable setup in Claude Code, because Claude sees `AGENTS.md` only if it decides to open the file. There are two fixes. Delete the `CLAUDE.md`, so that Claude Code (v2.1.277 or later) reads `AGENTS.md` directly. Or keep the file and replace the sentence with an import:

```markdown
@AGENTS.md
```